**Global-MMLU in Claude's performance data**

MMLU stands for Massive Multitask Language Understanding, and Global-MMLU is a version of that test set extended to 42 languages. Anthropic uses it to report how Claude models perform across languages. The reported scores are zero-shot, so no worked examples accompany the questions. Every number is expressed as a percentage of what the same model scored in English, which sets English at 100% for each model.